A contracts manager is drafting a vendor agreement for software that will reach customers in both the United States and Europe. He assumed open source terms work the same everywhere. The jurisdiction note in the memo produced by the `/oss-review` skill, part of Anthropic's claude-for-legal ip-legal plugin, says enforceability varies.

It gives three examples. AGPL's network trigger, which extends obligations to network use, has not been broadly tested in court. GPL-3.0's patent clause reads differently under US versus EU patent law. Dedications to the public domain are not universally recognized. The memo should therefore state the governing-law choice for any downstream distribution, such as vendor agreements incorporating the code, which is exactly his document. It should also flag any jurisdictions that the team's practice profile, the plugin's `CLAUDE.md` configuration, marks as escalate.